Amazon Bedrock's 5 MB image cap for Claude vision applies per image and is measured on the base64-encoded form. Amazon Bedrock (bedrock-runtime) has the same cap. It is one of three conditions on image input for these two platforms. The others are a lower total request size and a restriction to base64 sources, which rules out URL references and Files API `file_id` references. Vision is nonetheless a stable feature on both.